Threads that have gone idle in a Claude Managed Agents (beta) session keep using capacity, and archiving them is what frees it. Three kinds of thread use none of that capacity: the primary thread, advisor consultation threads, and threads belonging to a workflow run. All the rest count toward the limit of 25 child threads that a session can hold at once.